**Q: How do I fetch the past week of Claude API token usage, one row per day, in Python?**

Query the Messages Usage API (`usage_report/messages`), part of the Usage & Cost Admin API. For the last N days, set `ending_at` to the start of the current UTC day, `starting_at` to that time minus N days, `bucket_width` to `"1d"`, and `limit` to N. For a week, N is 7.

```python
import os
from datetime import datetime, time, timedelta
import requests

days_back = 7
end_time = datetime.combine(datetime.utcnow(), time.min)
start_time = end_time - timedelta(days=days_back)
params = {
    "starting_at": start_time.strftime("%Y-%m-%dT%H:%M:%SZ"),
    "ending_at": end_time.strftime("%Y-%m-%dT%H:%M:%SZ"),
    "bucket_width": "1d",
    "limit": days_back,
}
headers = {
    "anthropic-version": "2023-06-01",
    "x-api-key": os.getenv("ANTHROPIC_ADMIN_API_KEY"),
    "Content-Type": "application/json",
}
url = "https://api.anthropic.com/v1/organizations/usage_report/messages"
response = requests.get(url, headers=headers, params=params, timeout=30)
```

The environment variable must hold an Admin API key.